**Using Claude Desktop with a screen reader**

Marcus is a blind paralegal who works on a Mac with VoiceOver. His VoiceOver commands sometimes opened a Claude input window he hadn't asked for, its controls were announced without names, and a connection failure could go unnoticed because focus stayed elsewhere.

The window was Quick Entry, and Claude Desktop v18.19841.1 (2026-12-01) improved screen reader support in four ways:

- VoiceOver commands stopped opening Quick Entry.
- Quick Entry's controls on macOS, and its window on Windows and Linux, got names.
- The "Couldn't connect to Claude" screen and the crash screen began taking focus.
- Tab began returning to Claude after a screen reader reaches a blank area.

Updating to that version addresses all three of Marcus's problems. If VoiceOver lands on a blank area, he presses Tab to get back to Claude.